**Repeatable flags: `--tool` and `--event`**

`--tool` and `--event` are repeatable flags in the `ant` CLI for the Claude API. Each occurrence appends one element to an array in the request.

```bash
ant beta:agents create \
  --name "Research Agent" \
  --model '{id: claude-opus-5-6}' \
  --tool '{type: agent_toolset_20260401}' \
  --tool '{type: custom, name: search_docs, description: Search the documentation, input_schema: {type: object, properties: {query: {type: string}}}}'
```

This command for the beta agents resource passes `--tool` twice, so the array has two elements: the `agent_toolset_20260401` toolset and a custom tool named `search_docs`.